Data teams often build elaborate analytics environments with no process for knowing how accurate their agents are, a pattern Anthropic's data team says it sees commonly. One way to find critical gaps is a set of plain question/answer pairs, used much as an ML model is tested offline. Such a set won't reveal the performance of agents running online. Anthropic's June 3, 2026 article on self-service analytics with Claude calls these pairs offline evals.